Model tier comparison is the step in which a developer picks a Claude model for a multilingual application by balancing three things: quality across languages, cost and latency. Claude Platform's Models overview supports this comparison. The Global-MMLU scores published for Claude Fable 5.2, Claude Opus 5.6, Claude Sonnet 5.6 and Claude Haiku 5.5 do not replace it, because each score is a percentage of that model's own English result and is meant for comparing languages within a model, not for ranking models.